Only the pricing committee at a wine importer is supposed to use a certain discount calculator, so an admin narrowed its settings to that group. Days later, Claude was still loading it in the general sales channel in Slack.

This can happen with Claude Tag. A plugin in a Claude Tag Bundle, which gives Claude tools in the Slack channels and workspaces it's attached to, can keep loading even when its installation settings limit it to a group of members or make it `not_available`. To stop it, the developer removes it everywhere it was added: any list a pipeline sends, each Bundle holding it, and other attachment places in claude.ai, such as all of Slack, a workspace, or a channel. Bundle removals can use the Claude Tag API (beta, Claude Enterprise organizations only). A session that's already running might keep the plugin afterward.